Dead code can linger in a Claude API client written for the first release, `2023-01-01`: a stream handler matching the line below, or response logic that tests for the legacy values `exception` and `truncated`.

```
data: [DONE]
```

That streaming event was judged unnecessary and removed, and the two legacy values were taken out of responses at the same time. Both removals belong to API version `2023-06-01`.